**Q: New here. I enabled agent teams in Claude Code. How do I actually create the team?**

Describe the task and the teammates you want in plain language. For example:

```text
I'm designing a CLI tool that helps developers track TODO comments across
their codebase. Spawn three teammates to explore this from different angles:
one on UX, one on technical architecture, one playing devil's advocate.
```

This prompt works well because none of the three roles has to wait on another. Claude then fills in a shared task list (in a session that has the Task tools), spawns a teammate for each perspective, has them explore the problem, and synthesizes their findings at the end. Agent teams are experimental, and spawning teammates needs an interactive session.